**PHP `RefusalFallbackMiddleware`: how much history cleanup is automatic?**

*Claude PHP SDK with tools. After a fallback, what's left for me to filter?*

PHP does part of the job. The client-side refusal fallback middleware (beta) removes `fallback` blocks, the markers of a handover between models, from the history before sending. From a turn that has a `fallback` block, the PHP version also removes unanswered `tool_use` blocks, on streaming requests.

You leave out the rest yourself. The full set, which the C#, Go, and Java middleware removes from before the turn's last `fallback` block, is thinking blocks, `connector_text`, every `tool_use`, and each `server_tool_use` with no result. Filter whichever of those the PHP middleware leaves in place, keeping in mind that its `tool_use` removal covers only unanswered calls on streaming requests.